**Glossary: platform namespaces in the Anthropic PHP SDK**

Several classes in the Anthropic PHP SDK, the PHP library for the Claude API, share the short name `Client`. The namespace, usually visible in a file's `use` statement, tells which cloud platform a class talks to. The entries below are in alphabetical order and cover the Bedrock, Foundry and Google Cloud namespaces.

**`Anthropic\Bedrock`.** This namespace holds both Amazon Bedrock clients. `Anthropic\Bedrock\Client` is for `bedrock-runtime`, which is the `InvokeModel` API. `Anthropic\Bedrock\MantleClient` is for `bedrock-mantle`. Seeing the namespace alone is not enough here, because the class name decides which of the two Bedrock integrations the code uses.

**`Anthropic\Foundry`.** Applications that reach Claude on Microsoft Foundry use `Anthropic\Foundry\Client`. An instance is obtained by calling the static method `::withCredentials()`.

**`Anthropic\GoogleCloud`.** The class `Anthropic\GoogleCloud\Client` connects to Claude Models on Google Cloud (Anthropic managed). It is a beta client. Despite its broad name, it covers only the offering that Anthropic manages. Compare `Anthropic\Vertex`.

**`Anthropic\Vertex`.** The class `Anthropic\Vertex\Client` connects to Claude Models on Google Cloud (Google managed). Compare `Anthropic\GoogleCloud`.

**A note on clouds with two entries.** Amazon Bedrock's two clients share a namespace and differ by class name. Google Cloud's two clients share the class name `Client` and differ by namespace, and the choice between them follows who manages the offering: `Vertex` when Google does, `GoogleCloud` when Anthropic does. A request such as "add the Bedrock client" or "add the Google client" needs one more detail before a PHP developer can write the import.